`RUNBOOK.md` is a file that comes with the video-sdk/web skill of the partner-built Zoom plugin for Claude, in the anthropics/knowledge-work-plugins repository. The skill lists it under the heading "Operations" and describes it as a "5-minute preflight and debugging checklist". It applies to integrations built with the Zoom Video SDK for Web.